# Questions and answers: setting up Google Cloud identities in Claude Tag

**Who is allowed to connect one?**
An organization Owner can, and so can an admin with full Claude Tag management permission.

**Where does the setup start?**
It starts on the **Federated agent access** page, listed under **Claude Tag** in the admin settings sidebar. The **Cloud roles** section of that page has the **Connect a Google Cloud identity** button, which opens the dialog. The resulting connection lets Claude call Google Cloud APIs by exchanging a short-lived identity token at your workload identity pool.

**Does each connection need its own workload identity provider?**
No. A provider can back several connections, for instance one that acts as a service account and one that doesn't. The condition is that two Google Cloud connections in the same access bundle never list the same host under **Allowed hosts**.

**How does a connection end up in a bundle?**
The last step of the dialog asks for one. Choose it from the **Access bundle** list, or click **New bundle** if the dialog shows it, fill in **Bundle name**, and click **Create bundle**. Clicking **Connect identity** then creates the connection in that bundle with the hosts you entered.

**Which channels can use the identity?**
Each connection applies wherever its bundle applies, subject to the limits for channels with guests and Slack Connect channels. A bundle made inside the connect dialog reaches no channel until someone chooses places for it.

**Can the hosts be changed afterward?**
Yes. Go to the **Claude's connectors** tab and open the **Edit connection** dialog from the connection's row.